A `message_batch` object is what the Claude API returns with status 200 from `POST /v1/messages/batches`. It carries an `id`, five timestamps, a `processing_status`, a tally in `request_counts` and a `results_url`. The example response shows every field filled in:

```json
{
  "id": "msgbatch_013Zva2CMHLNnXjNJJKqJ2EF",
  "archived_at": "2024-08-20T18:37:24.100435Z",
  "cancel_initiated_at": "2024-08-20T18:37:24.100435Z",
  "created_at": "2024-08-20T18:37:24.100435Z",
  "ended_at": "2024-08-20T18:37:24.100435Z",
  "expires_at": "2024-08-20T18:37:24.100435Z",
  "processing_status": "in_progress",
  "request_counts": {
    "canceled": 10,
    "errored": 30,
    "expired": 10,
    "processing": 100,
    "succeeded": 50
  },
  "results_url": "https://api.anthropic.com/v1/messages/batches/msgbatch_013Zva2CMHLNnXjNJJKqJ2EF/results",
  "type": "message_batch"
}
```

These values are illustrative: `ended_at` and `results_url` are specified only once processing ends.